**Can an outdated `axt-verify` binary produce a false tampering alarm?**

It can. `axt-verify` is Anthropic's open-source verifier for the Access Transparency transparency log, which is in beta. It rebuilds each event's leaf, meaning its entry in the log, and checks an inclusion proof against the signed root hash. Leaves carry a version. A release that cannot rebuild a particular leaf version exits with status `1` and reports, for every event whose leaf has that version, that the inclusion proof does not reproduce the signed root hash. Running a release that rebuilds the version clears those failures. The explanation has limits: if you already run the newest release, or the failures remain after upgrading, you have a security finding.